**How to refresh a Claude model configuration from the shell**

Configuration files collect model IDs and price assumptions that may have gone stale. This procedure checks them against the current Claude Platform documentation with `curl`. The recommended reader is the Claude Platform docs MCP server, which serves the docs to an agent session as tools. Direct fetching, with `curl` or a web fetch tool, is the fallback for when those tools are unavailable or a call to one fails. It works because documentation URLs on platform.claude.com that end in `.md` return Markdown.

1. Download three pages.

```bash
curl -o models.txt  https://platform.claude.com/docs/en/about-claude/models/overview.md
curl -o prices.txt  https://platform.claude.com/docs/en/about-claude/pricing.md
curl -o changes.txt https://platform.claude.com/docs/en/release-notes/overview.md
```

Run the commands even in a restricted environment, since trying the fetch is better than assuming that it is blocked.

2. Compare each configured model ID with `models.txt`. The Models Overview page covers all Claude models and gives their current IDs, context windows, pricing and comparative latency, so context window assumptions can be checked in the same pass.

3. Update the rates in any cost estimate from `prices.txt`. The Pricing page quotes current prices per million tokens, for input and output, so convert to that unit if your estimate uses another.

4. Read `changes.txt` back to the date of your last refresh. The Release Notes consist of dated entries that add or change a model, a feature, a parameter or a default. A changed default deserves attention, because it concerns settings that your configuration may never mention.